**We run an Activity Feed poller and a separate session transcript exporter against Anthropic's Compliance API. I budgeted 600 requests a minute for each. Correct?**

No, they draw on one pool. The limit is 600 requests per minute for each parent organization, and it is shared across every `/v1/compliance/*` endpoint, every key, and every linked organization. Your two jobs together must stay within 600, even when they use different keys.

The exporter may face a further constraint. The remote session endpoints carry a second request budget on top of the shared limit, while the local session endpoints do not. If the exporter calls remote session endpoints, plan for both budgets, and handle `429 Too Many Requests` responses according to their headers and the retry contract.